**Q: I assumed every project-level Claude Code file goes inside `.claude/`, so I was about to put `.mcp.json` there. Is that right?**

No, `.mcp.json` is one of three exceptions. Most project-scope files do live in your repository under `.claude/`, but these sit at the repository root:

- `CLAUDE.md`, the project instructions
- `.mcp.json`, the team's Model Context Protocol (MCP) servers
- `.worktreeinclude`, the list of gitignored files to copy into new worktrees

```text
CLAUDE.md
.mcp.json
.worktreeinclude
.claude/settings.json
```

Global-scope files work differently. They live in `~/.claude/` in your home directory, and Claude Code applies them across all of your projects.